`inferenceVertexCredentialsFile` is the Vertex key in Claude Desktop on 3P (third-party) that names a service-account JSON file by its full path, and it can be left unset. In that case, Code sessions over SSH to a Linux or macOS host use the credentials file that this command leaves on the remote host:

```
gcloud auth application-default login
```

The file that counts for such a session is the one on the SSH host, not one on the computer where Claude Desktop runs.